Video elements in Custom UI mode of the Zoom Meeting SDK for Windows, such as Active and Normal elements, are not separate windows. Each is a logical render region within a single D3D (Direct3D) surface, the one belonging to the video container. An element's position is given with `SetPos(RECT)`, which tells the SDK's compositor where in the container to place that video texture:

```cpp
pActive->SetPos(rect);
```